A tutoring marketplace records each subject team's channel by the ID that Slack assigned, and its developer wants to adjust Claude in those channels from Python.

Updates through the Claude Tag API, the beta that lets Claude Enterprise organizations change Claude's Slack settings, are addressed to a different identifier: the channel's `slch_` ID. Slack's own IDs serve as filters for finding it. The list call takes the Slack workspace ID and the Slack channel ID:

```python
import anthropic

client = anthropic.Anthropic()

page = client.beta.organization.claude_tag.slack_channels.list(
    slack_workspace_id="T01ABCD2EFG",
    slack_channel_id="C05HJKL6MNP",
)

for channel in page.data:
    print(channel.id)
```

The printed `channel.id` starts with `slch_`. The developer adds a column for it beside the Slack ID and passes it as the first argument of later `slack_channels.update` calls. The call needs an Enterprise Admin API key in `ANTHROPIC_API_KEY`. An empty list means the channel may still need to be set up.